Timestamps from a conference-scheduling agent say that a typical request is slow, and they say nothing about the reason. The engineer on call is considering paying for more Claude API test runs.

Reading the application's code is unbilled, and it is the only source for structural facts that no log shows. Two places matter: the request-building code and the agent loop, which is the code that repeatedly calls the model and runs tools. The engineer reads them with four questions:

- What does each call send, and is it cached?
- How many calls does a task make, and what happens between them?
- What does the model write, thinking included?
- What does the user see meanwhile?

In this agent, the loop might turn out to check room availability one room after another between calls.